**Q: I've built on Twilio for years and use more than messaging. How much of the product line do Twilio Skills handle? I'm assuming SendGrid and Verify are in there.**

Both are included. The Claude marketplace listing for the Twilio plugin, which brings Twilio Skills into Claude Code, names six areas directly: SMS, Voice, WhatsApp, Verify, SendGrid and Compliance. It then extends the coverage to "30+ products." Twilio Skills are procedural knowledge written for AI coding agents, telling them which APIs to call, in what sequence, and what to steer clear of, so by the listing's account that guidance spans the named areas and the 30+ products.